A schoolteacher has an idea for a tutoring business but no designer, engineer or finance chief to call on, and she assumes that rules her out. Bryan McCann, CTO of You.com at the time of Anthropic's customer story, predicted that AI would lower barriers like these. He said, "I think the time to execution will drop for many things—using AI is like having access to designers, engineers, PMs, CFOs, etc. This will provide more equal access to knowledge and experience, allowing more people to go from an idea to a business or product much faster." This is McCann's forecast about the future. His company, You.com, uses large language models including Claude to help people research and automate work.